Near Opus-level intelligence at costs near Sonnet levels is the result that Anthropic claims for one particular pairing of Claude models in an agent. Sonnet or Haiku does the work as the executor, and Opus supplies guidance as the advisor. Anthropic reported on April 9, 2026 that developers seeking a better balance of intelligence and cost had converged on this setup, and it tested Sonnet 4.6 and Haiku 4.5 with Opus 4.6 advising. The company's term for the setup is the advisor strategy.